**Q: What has to exist in the Claude Console before Workload Identity Federation works?**

Three resources, all configured before any workload can federate to the Claude API:

- A service account (`svac_...`), the non-human identity that the workload acts as.
- A federation issuer (`fdis_...`), which registers your OpenID Connect identity provider with your organization.
- A federation rule (`fdrl_...`), which binds the issuer to the service account.

Read together, they form one statement of trust: "tokens signed by issuer X, with claims that look like Y, may act as service account Z." The issuer supplies X, the rule's match conditions supply Y, and the service account is Z.